**So we went with `acme-claude-retention`, ran the apply, and learned the name is taken. Does starting over wipe out what Terraform already made?**

It doesn't wipe it out: the key and the roles from that first apply remain in your Google Cloud project. To restart customer-owned storage setup for Enterprise Frontier Safeguards (beta), first delete the storage destination, which is the Claude Console's name for Anthropic's record of your bucket (the Admin API calls it an External Storage). Then go through the steps for creating and testing the bucket again, using a different bucket name and a new empty folder for the Terraform file.